**Reading the change history of a memory store**

To see how the memories in a memory store have changed over time, send a `GET` request to the store's `memory_versions` path on the Claude API. Put the store's `memstore_...` ID where the path expects `memory_store_id`. For a store with the ID `memstore_01Wf3kQ8tZxB2mVr7HcJ4aNd`, the request line looks like this:

```
GET /v1/memory_stores/memstore_01Wf3kQ8tZxB2mVr7HcJ4aNd/memory_versions
```

The operation that serves this path is named List Memory Versions, and it is in beta.